Vaults and credentials in Claude Managed Agents (beta) are scoped to the workspace. A vault is the set of third-party credentials tied to an end user, and any API key that has access to the workspace is able to reference it, or its credentials, when creating a session. Revoking access is done by deletion: remove either the vault or the individual credential.